**What stays the same when listing memory versions on another platform**

Moving a request for a memory store's version history from the Claude API to Claude Platform on AWS, or to Google Cloud (Anthropic managed), changes the URL and the authentication, but two headers carry over unchanged. One sets the API version to `2026-10-21`, and the other names the beta `agent-memory-2026-07-22`. In all three example calls to the beta List Memory Versions endpoint, those values go in `anthropic-version` and `anthropic-beta` respectively.

```
anthropic-version: 2026-10-21
anthropic-beta: agent-memory-2026-07-22
```